A figure of 40,000+ characters of security data processed is one headline result in Anthropic's case study of Stairwell, a cybersecurity company that uses Claude. Two other results accompany it: complex security data gets analyzed with minimal prompt engineering, and technical security findings become clear, actionable insights that teams of every experience level can use.